Olek, an operations analyst at a furniture maker, wants the numbers from a spreadsheet his team keeps in Claude. His request for a specific revision fails with `422`, and asking for a ZIP produced the same refusal.

He is calling the wrong Compliance API endpoint for this kind of Artifact. A Claude Doc's or a Claude Sheet's version with more than one file gets `422` `multi_file_unavailable` from `GET /v1/compliance/apps/code/artifacts/{artifact_id}/versions/{version_id}` with or without `multi_file_format=zip`. Such a version holds only the web page that displays the Doc or the Sheet.

The Sheet's data, or a Doc's text, comes from the Artifact's content endpoint, which takes no version ID in its path:

```bash
curl "https://api.anthropic.com/v1/compliance/apps/code/artifacts/$ARTIFACT_ID/content?multi_file_format=zip" \
    -H 'anthropic-version: 2026-10-21' \
    -H "Authorization: Bearer $ANTHROPIC_COMPLIANCE_API_KEY"
```

His script can route by `artifact_type`: `claude_docs` and `claude_sheets` go to this call.